**Worked example: walking a frontier-hard eval to a cheaper Claude configuration**

This trace replays a measured Claude model migration on a very hard eval. A cell is one model tier at one effort level. A cell passes if it meets a quality floor registered before the first round. The incumbent is the passing cell on record, and once one exists only cells projected to cost less get run.

1. **Entry tier, low effort: fail.** The score is under the floor, so the walk moves right to more effort on the same tier.
2. **Entry tier, medium effort: pass by one point.** The margin is smaller than the run-to-run noise bar. Promotion to incumbent waits for a second run. Later data showed why: the configuration scored 11 of 20 when it was selected, then 11, 6 and 11 on three fresh confirm runs with nothing changed. A single run that clears by one point can just as well come back a 6.
3. **Mid tier, low effort: next probe.** With an incumbent set, the walk drops a tier. The actual program never ran this cell, though it was projected cheaper than the cells it did run.
4. **Mid tier, medium effort: fail.** A fail at step 3 would lead here. The program did run this one. It cost less than the incumbent and failed badly.
5. **Mid tier, high effort: never run.** The walk prunes this cell on cost and stops. The actual program paid real money to discover that it was priced above the incumbent, which means it could not have won at any score.